Hana teaches violin remotely and has asked her developer for a sharper picture, because she needs to see a student's finger positions clearly. The lesson site runs on the Zoom Video SDK for Web.

One option for the developer is WebRTC mode. According to the Zoom plugin's reference in anthropics/knowledge-work-plugins, this mode provides direct peer-to-peer streaming with HD video support, and its listed benefits are up to 1080p HD video and improved performance for direct streaming.

The mode is chosen when the client is initialized, by adding `webrtc: true` to the options:

```javascript
await client.init('en-US', 'Global', {
  patchJsMedia: true,
  webrtc: true  // Enable WebRTC mode
});
```

Since the flag belongs to `init`, it is set before the session is joined. The developer should tell Hana that the claim is "up to" 1080p, which is a ceiling.